**I assumed each end customer needs a separate AWS account for Enterprise Frontier Safeguards on Bedrock. That's a lot of accounts. Is that right?**

No, the separation happens one level lower. When you run an Enterprise Frontier Safeguards (EFS) platform on Amazon Bedrock, serving Claude to your own end customers, each end customer who uses EFS gets a dedicated Bedrock project inside your AWS account.

You link each project to a user profile held in your Anthropic organization, one profile per end customer. That profile is what identifies the end customer to Anthropic, so when an issue comes up with one of them, Anthropic can isolate it from everyone else you serve. Ten EFS customers means ten projects and ten user profiles, with EFS on for each project and off for the account as a whole.